**Q: Anthropic Admin API, group and custom role endpoints: special header still required?**

No. The `ce-user-management` header is no longer needed on the Admin API's group and custom role endpoints. Anthropic dropped the requirement when it moved Enterprise user management out of beta and made it a stable API, as announced in its changelog.

That header is separate from the beta headers for the Files API and Skills API, which left beta in the same announcement. Those applied to requests to `/v1/files` and `/v1/skills`, while `ce-user-management` is the one that Anthropic named for the group and custom role endpoints in the Admin API.